An engineering director has read the plan for rewriting a warehouse system and is ready to approve only its first stage. She wants her approval recorded without hand-editing the document or disturbing its text.

The code-modernization plugin's live pane for Claude Code (early access, enabled with `CLAUDE_CODE_ENABLE_FUNCTION_HOOKS=1`) offers a sign-off dialog for the brief. It opens from the **sign the brief** button, shown while the brief is unsigned, or from the command:

```
/modernize-sign [name, role]
```

The dialog fills in the brief's approval block with three items: who approved, when, and whether the approval covers Phase 1 or the full plan. The director gives her name and role, picks Phase 1 and signs. The dialog changes nothing else in the file, so the rest of the brief reads exactly as she reviewed it.